# Decision Guide: Which Zoom Commerce Endpoint Retrieves What

The Commerce reference in the partner-built Zoom plugin (anthropics/knowledge-work-plugins) lists the Zoom Commerce API's endpoints by tag. This guide starts from the information needed.

**If you need accounts:** for all accounts associated with a Zoom Partner/Sub-Reseller by account type, use `GET /commerce/accounts` (`getAllAccounts`). For the details of one Zoom Partner, Subreseller or End Customer account, use `GET /commerce/accounts/{accountKey}` (`getAccountDetails`).

**If you need billing records:** every Billing endpoint is a GET. Choose `/commerce/billing_documents` (`getAllBillingDocs`) for all billing documents of a distributor or reseller. Choose `/commerce/billing_documents/{documentNumber}/document` (`downloadBillingDoc`) for the PDF of a billing document ID. Choose `/commerce/invoices/{invoiceNumber}` (`getInvoiceDetail`) for detailed information about a specific invoice for a distributor or reseller.

**If you need products or prices:** the Zoom Product Catalog for a Zoom Partner is fetched by POST, at `POST /commerce/catalog` (`getOffers`). Details of one Zoom product or offer come from `GET /commerce/catalog/{offerId}` (`getOfferDetail`). When a downloadable pricebook file is wanted, call `GET /commerce/pricebooks` (`downloadPricebook`).

**If you need orders:** `GET /commerce/orders` (`getAllOrders`) returns all orders for a Zoom partner, and `GET /commerce/orders/{orderReferenceId}` (`getOrderDetails`) returns details by order reference ID. To see delta order metrics and subscriptions in an order, send `POST /commerce/order/preview` (`createOrderPreview`). Creating the subscription order is a separate call, `POST /commerce/order` (`createOrder`).